No advisor setting lets a client read the advice given to a Claude Managed Agents (beta) agent on `claude-sonnet-5-6`. The same limit applies to every agent on Claude Sonnet 5.5 and later, Claude Opus 5 and later, Claude Fable 5.1 or 5.2, and Claude Mythos 5.1 or 5.2. These models cannot be paired with a plaintext advisor, whose text the client could see; they accept only redacted advisors, whose guidance the agent reads on the server.